Stop and ask is the instruction Claude gets whenever a policy redraft in Anthropic's regulatory-legal plugin would break one of six rules. Three limit what Claude does with its draft: it proposes rather than edits, leaves the tracker gap open, and does not apply changes. Three shape the draft: confirm the policy version, keep edits as small as possible, and keep `[verify]` tags in the text. The `/policy-redraft` skill in anthropics/claude-for-legal names these its hard guardrails and describes them as load-bearing.